Now and then a data analyst messages the IT administrator: "I've run out of Claude budget again and the project is stuck." The administrator wonders how many others hit the same ceiling without saying so.

On a Claude Enterprise plan with smart reports turned on, a report's Recommendations section identifies people whose work is being held back by their spend limit. Smart reports analyze a sample of a team's Claude transcripts.

The limit can be raised directly from the report, under two conditions that must both hold. The administrator needs billing permission and must be using the report's attributed view. Seeing who ran a session depends on the organization's "Allow attribution to individual users" toggle, which is off by default, and each reveal of names is logged. Smart reports should not be used to evaluate individual performance or make employment decisions.